**Q: I'm poking around the research agent in Anthropic's claude-agent-sdk-demos repo and found a REFERENCE.md under the pdf skill. What's it for?**

That file, `research-agent/.claude/skills/pdf/REFERENCE.md` in anthropics/claude-agent-sdk-demos, is titled "PDF Processing Advanced Reference". It belongs to the pdf skill included with the multi-agent research system, a demo that coordinates specialized subagents to research a topic and produce PDF reports. The file covers what the main skill instructions leave out: advanced PDF processing features, detailed examples and additional libraries. Among its contents are the Python library pypdfium2, the JavaScript library pdf-lib, performance optimization tips for jobs such as large files and text extraction, and troubleshooting for common issues.